**One error banner for three different problems**

The admin panel of a hotel concierge chatbot shows "Too much traffic" for every HTTP 429 from the Claude API. Twice the banner has lit up while hardly a guest was chatting, and the developer went looking for a surge that never happened.

A 429 (`rate_limit_error`) does not always mean heavy traffic. The possible causes are:

- **A per-minute limit was exceeded:** requests (RPM), input tokens (ITPM) or output tokens (OTPM).
- **The usage tier's monthly spend cap was reached.** No `retry-after` header is sent, retries fail until access resumes, and on the Messages API `error.details.error_code` is `enforced_spend_limit_reached`.
- **Schema compilation time ran out.** On Claude Opus 5.6 and Claude Sonnet 5.6, each organization has a share of time for compiling JSON output schemas. Using it up gives the code `schema_compilation_rate_limit_exceeded`; on Amazon Bedrock and Vertex AI the status is 529.

The panel needs a separate message for each.